**Why isn't `UNI-V3-POS` in the regular token table of my TRES validation report?**

It is removed on purpose. `UNI-V3-POS` is a position NFT token, and the `tres-asset-balance-validation` skill in the TRES Finance plugin for Claude Code filters those rows out of the regular balance comparison against DeBank. Other examples the skill names are `UNI-V4-POS`, `RCL`, `SAB-LOCKUP`, `SLP` and `STEER`. The reason is that these rows are replaced by the underlying token rows from DeFi positions. Look in the wallet's DeFi Positions section of the report, where the tokens inside the position are what get compared.